**Post-mortem exercise: the proxy that retried a token refresh**

Consider a hypothetical back end that uses Linked billing (Claude Platform OAuth, beta) and holds an OAuth token pair for each customer.

**What happened.** A customer's access token, valid for at most 1 hour, was nearing expiry. The service posted the customer's refresh token to the token endpoint at `auth.claude.com`, which normally answers with a new access token and a new refresh token. The response never arrived. An outbound proxy resent the identical request 45 seconds after the first attempt, and the customer's connection ended.

**Why.** A refresh token works once. The only allowance is a single repeat within 30 seconds, for recovering an answer you lost. A resend after that window ends the connection, and the customer has to be linked again.

**Contributing factor.** No Anthropic SDK covers `auth.claude.com`, so the team wrote a plain Python `httpx2.post` to `https://auth.claude.com/v1/oauth/token`. A plain call like that has no failure handling, although some retries end the connection and some failures mean pausing refreshes for every customer.

**Actions.**

1. Disable automatic retries for the refresh request in the HTTP client and in every proxy on the path.
2. Let one service do all refreshing, one refresh at a time per customer. Its replicas share a lock, held from reading the stored tokens until the new ones are stored.
3. After a successful refresh, save the new refresh token before using the new access token. The new refresh token supersedes the one sent, and the earlier access token stops working within a few minutes.